Monthly API credits from a Claude Max, Ultra, or Team plan are used first: for the usage they cover, they are spent before any credits that have been purchased. They are also shared. Everyone who has an API key in the Claude Console organization linked to the plan draws from the same balance.